If an application shows people what Claude is doing while it works, the relevant prompting advice depends on the model. With Claude Opus 5, Opus 5.5, Sonnet 5.5, Fable 5.1 or Fable 5.2 (and Mythos 5.1 or Mythos 5.2), look in that model's Anthropic prompting guide for user-facing progress updates. The label shifts elsewhere: the Claude Sonnet 5.6 guide pairs progress updates with reports, the Claude Opus 5.6 guide says simply progress updates, and the Claude Fable 5 guide addresses long-run progress claims.